Anthropic Support handles submissions of the **Request higher limits** form, which organizations on Claude Models on Google Cloud (Anthropic managed) use in the Claude Console to ask for larger rate limits. After reviewing a request, Support replies to the address given in **Contact email**. Each organization is allowed one request every 24 hours.